**What does "split reading from acting" look like in practice?**

**Answer:** In Claude Managed Agents (beta), it means three agents in one multiagent session:

- **Lead:** the agent the session runs. It has no built-in tools and names the other two in the `predefined_agents` list of its `subagents`.
- **Fetcher:** only `web_fetch` and `web_search`, each with `allowed_domains`.
- **Writer:** tools that write files, run commands, or change records, and no web tools.

The fetcher's tools in Python:

```python
tools = [
    {
        "type": "agent_toolset_20260401",
        "default_config": {"enabled": False},
        "configs": [
            {
                "name": "web_fetch",
                "enabled": True,
                "allowed_domains": ["help.example.com"],
            },
            {
                "name": "web_search",
                "enabled": True,
                "allowed_domains": ["help.example.com"],
            },
        ],
    },
]
```

Keep the writer's tools on `auto` or `always_ask`. The agents still share the sandbox and vault credentials.